**When `+` or `/` appears in the secret**

Most Inference hooks signing secrets contain a `+` or a `/`, and those characters expose a common verification bug. A URL-safe base64 decoder turns such a secret into incorrect key bytes, so the HMAC that your AI security server computes won't match Anthropic's. That server is the HTTPS service returning allow or deny verdicts for a Claude Enterprise organization. The fix is a standard base64 decoder, matching the alphabet used for both the secret and the header's signature. Apply it only to the part after the `whsec_` prefix.